# Decision guide: producing Linux configuration for Claude Desktop on 3P

First decide whom the settings are for.

**One user's own settings.** Use the in-app configuration window (**Developer → Configure Third-Party Inference…**), which writes to the local directory `~/.config/Claude-3p/configLibrary/`. Linux offers no per-user managed location for Claude Desktop on third-party (3P).

**Managed settings for the device.** These live in one JSON file, `/etc/claude-desktop/managed-settings.json`. There are three ways to fill it.

| Situation | Approach | Watch for |
| - | - | - |
| The configuration is already built in the in-app window | Click **Export**, pick **JSON config**, and save the result at the managed path | Update the device beforehand, since earlier Claude Desktop versions reject the export. Don't edit the file, except when setting up `sshHostProgramsPreinstalled`, whose keys go at their nested places in the export |
| You write the file by hand | Use native JSON for arrays and objects | Key names must match the configuration reference exactly |
| A profile exists for macOS or Windows | Reuse its values | String-encoded values are accepted, so they need no conversion to native JSON |

Either of these lines is therefore valid in a hand-written file:

```json
"inferenceCustomHeaders": { "X-Tenant-Id": "acme" }
```

```json
"inferenceCustomHeaders": "{\"X-Tenant-Id\":\"acme\"}"
```

Whichever route you take, verify the outcome in `main.log`. It identifies any key that fails schema validation, and a search for `managed-settings.json` shows why the file was rejected, if it was. The log is in `~/.config/Claude/logs/`, or `~/.config/Claude-3p/logs/` once the app runs in 3P mode.